**What `messages` controls in a compaction request**

`messages`, in a Claude API compaction request (beta header `compact-2026-09-04`), defines exactly what gets summarized: every message in the array, with no exemption for recent ones. Passing the complete history therefore turns the newest turns into summary text along with the oldest. Keep-tail compaction, the pattern that preserves a tail of recent turns word for word, works by omitting those turns from this array. Only the older turns are sent, and the returned block is then placed in front of the omitted turns.